**Is there a small worked example of a Claude agent that reasons between tool calls?**

*I learn best by building something. Does Anthropic have a starter project that combines thinking with tools, and what do I need installed?*

Yes. The Claude Platform tutorial "Build an agent that thinks across tool calls" has you write a small inventory agent. It answers questions about a shop's stock by looking up made-up records with a single tool, `get_record`. The agent reasons between its tool calls and keeps that reasoning from one turn to the next. While building it, you see where thinking appears in a tool loop, what to send back to the API, and what it costs.

There are two prerequisites: the SDK for your programming language and a credential for the Claude API.